A bug ticket lands at a greeting-card generator: "Limit was 50 cents, session shows 53. Overcharged?" The developer had expected generation to be cut off the instant the limit was hit.

That reading is expected behavior in Claude Managed Agents (beta), not a billing error. A session budget is enforced between model requests, not in the middle of one. Before each model request, the platform checks the session's consumed list cost, its total at public list rates. Once that total reaches the cap, every thread pauses before its next request.

The request that carried the total over the line was admitted while the session was still under the cap, so it runs to completion. A paused session's `list_cost` therefore reads at or a fraction past `max_list_cost`. Both are in US cents, so a session capped at `"50"` can pause at `"53"`, exactly as in the ticket.